**Q: When I edit one handbook section, what else in the handbook does Anthropic's handbook-updates skill go looking for?**

Step 3 of the `handbook-updates` skill, part of Anthropic's employment-legal plugin, tells Claude to search the handbook for references to the changed section. It names three kinds:

- Other policies that cite the section, such as a line reading "see the PTO policy for accrual rates".
- Defined terms that the section uses or defines.
- State supplements, the state-specific additions, that modify the section.

For every cross-reference found, the skill has Claude ask whether it still makes sense after the change and flag any that break. The results go into a cross-reference impact table in the output.